The Mintlify plugin for Claude lists four key capabilities in its marketplace entry. It creates and edits pages with correct MDX and component syntax, MDX being the format of Mintlify pages. It restructures a site's navigation. It updates the site configuration. It also opens pull requests containing the changes.